A medical writer reviewing a forecast report notices that the word "estimand" appears with no definition, and she wonders whether the editing step missed it. Under the copy-editing prompt of Anthropic's Clinical Trial Forecast skill, the missing definition is deliberate. The prompt tells Claude to write for a reader with a pharma development or biostatistics modelling background, and it says that standard terms of the trade need no explanation and should be used.

Its examples of such terms are responder difference in percentage points, non-responder imputation, estimand, co-primary, alpha allocation, attenuation, winner's curse, tetrachoric correlation, mixture prior, conditional power and Monte Carlo interval. The writer should therefore expect this vocabulary to appear unexplained in an edited report, because the intended reader already works with it.